**Caching features in the Anthropic C# SDK**

Top-level cache control, also called automatic caching, was added to the Anthropic C# SDK in version 12.8.0 on 2026-02-19. `WithCacheControl`, an extension to Microsoft.Extensions.AI that provides prompt caching support, arrived in version 12.17.0 on 2026-04-23. Cache diagnostics, a beta feature at the time, gained SDK support in version 12.21.0, released on 2026-05-13.